**One trace export that never needs a workspace checklist**

Teams at a growing game studio create new Claude API workspaces every month. Dmitri, who administers the organization, wants all of their traces in one collector without remembering to add each newcomer.

A telemetry destination (beta), which registers an OpenTelemetry endpoint for the organization, handles this when `workspaces.type` is `"all"`. Such a destination covers every workspace of the organization, including the default workspace, archived workspaces and workspaces created later. It doesn't have a workspace list, so there is nothing to maintain.

The body for `POST /v1/organizations/telemetry_destinations` is short:

```json
{
  "endpoint_url": "https://gateway.example.com",
  "workspaces": {"type": "all"}
}
```

This type doesn't take `workspace_ids`. If Dmitri later sets `all` on another destination through an update, that update empties the destination's workspace list.